# Decision guide: who handles a seat request in Claude for government?

In Claude for government, each person needs a seat to use Claude, and each seat belongs to a seat tier. A billing account funds one or more organizations and may have a pool of purchased seats. Different requests about those seats go to different people.

**"Our organization needs a larger share of the pool."**
This normally goes to a tenant administrator, who divides each account's pool among its organizations on the **Seats** page in the tenant admin portal.

**"The Seats page says Managed by instead of showing numbers."**
When an account displays **Managed by** and an organization's name in place of the number fields, its seats are in the hands of that organization's Primary Owners. Take the request to them.

**"The whole pool is too small" or "we want a tier that the pool doesn't include."**
Reallocating can't fix either problem. Contact Anthropic for more seats in a pool or for a new tier to be added to it.

**"This employee, or this team, should be on a particular tier."**
Organization owners make that assignment once the organization holds seats. They can assign a tier to an individual user or to users by directory group.

**"Our organization creates its own seat tiers. What share of the pool do we need?"**
It needs no share, because an organization that creates its own seat tiers doesn't need a pool.

A quick test is to ask what is changing: the size of the pool (Anthropic), the split among organizations (tenant administrator, or the named Primary Owners), or the tier of a person (organization owners).